**Two places a callback receiver hears about skipped events**

A platform engineer, Jonas, operates a service that receives incident alerts at an HTTPS address and renews its registration periodically. He asks whether he only finds out about missed alerts at renewal time.

He can find out sooner. In webhook mode of the MCP (Model Context Protocol) Events extension, SEP-3415 (created 2026-10-05, status Final), the client registers a callback URL with `events/subscribe` and refreshes it before its TTL runs out. The flag for skipped events, `truncated`, appears in the subscribe or refresh response:

```
{id, refreshBefore, cursor:<fresh>, truncated:true, ...}
```

For a gap detected between refreshes, the server POSTs a control envelope, so the client learns of it without waiting for the next refresh:

```json
{"type":"gap","cursor":"<fresh>"}
```

Jonas's service needs to handle both. In each case `cursor` is the new opaque stream position from which the server continues delivery.